**Q: If I type plain `/code-review` with no level, it just uses my session's effort, right?**

Only if you have never typed a level. Otherwise Claude Code reuses the last level from `low` through `max` that you typed, even in an earlier session, and shows a notice such as `Reusing high effort, the level you typed last time`. Typing a new level, like `/code-review high`, changes what later runs reuse.

Two cases leave the remembered level alone. A level passed in a non-interactive `-p` run doesn't update it. The `ultra` argument, which launches the cloud review, neither uses nor updates it. The session's current effort applies only when no level has ever been typed.